**Different sources, different judgment: choosing a coordinator**

Consider a sales rep preparing a proposal for a prospect. The rep searches the web for the segment's usual priorities, chooses matching customer stories from a case-study library, and computes prices from an internal rules sheet. No two of these steps use the same material or the same type of reasoning. That mix of separate sources and separate judgments is the sign that a task matches the multi-agent coordinator pattern in Claude Managed Agents, a beta feature in which a coordinator agent runs one specialist subagent per step. The Claude Cookbook uses exactly this proposal as its example.